Manually archiving a thread that belongs to a dynamic workflow run isn't needed in Claude Managed Agents (beta), since the server does that job. While the run remains open it isn't allowed either, unless the server got there first and the thread is already archived. An attempt on a not-yet-archived thread of an open run fails with status 400, and `error.details.error_code` is `"workflow_run_open"`.